Kwame, an analyst at a grocery chain, has been pasting rows of a sales spreadsheet into the prompt text. He would rather have the file itself present in the container.

The Claude Messages API has a content block for this, with `type: "container_upload"`. It represents a file to be uploaded to the container, and files uploaded through it are available in the container's input directory. The block needs a `file_id` string that identifies the file, and it accepts an optional `cache_control`. Kwame places it in the `content` array of a message in his `POST /v1/messages` request, using the `file_id` of his spreadsheet.

```json
{
  "role": "user",
  "content": [
    {"type": "container_upload", "file_id": "<file id>"}
  ]
}
```